Subsessions are what the Zoom Video SDK provides in place of native breakout rooms. On the web they are managed with the object from `client.getSubsessionClient()`. The Zoom plugin's reference shows the sequence: `createSubsessions` takes an array of names, `getSubsessionList()` returns the rooms, `openSubsessions(rooms)` opens them, `broadcast` sends one message to all rooms, and `closeAllSubsessions()` shuts them.

```javascript
const subsessionClient = client.getSubsessionClient();

const roomNames = ['Room 1', 'Room 2', 'Room 3'];
await subsessionClient.createSubsessions(roomNames);

const rooms = subsessionClient.getSubsessionList();
await subsessionClient.openSubsessions(rooms);

await subsessionClient.broadcast('Please return to main session in 5 minutes');

await subsessionClient.closeAllSubsessions();
```